**Q: Our webhook receiver is an app registered through a dashboard, and answering a live challenge request is awkward. Does that lock us out of MCP event webhooks?**

It doesn't. SEP-3415, the MCP Events Extension (created 2026-10-05, Final), requires endpoint verification before webhook delivery is activated, but the runtime consent handshake is not the only way to satisfy it. The proposal also offers three other verification paths: allowlist, out-of-band and well-known.

These exist for receivers where a runtime handshake is awkward. The proposal names dashboard-registered apps like yours, and gateways that can prove control of their origin. Verification itself stays mandatory, since its purpose is to stop an attacker from pointing a subscription at a victim's URL and flooding it. The current MCP specification holds the authoritative requirements.